**Retrying a refused request on another model in Rust**

A refused beta Messages request can be forwarded automatically to the next entry in a list of models that you supply. Each switch of model leaves a `fallback` block in the message, just as the API's `fallbacks` param does, and a `BetaFallbackState` passed through `Call::extension` holds the conversation on whichever model accepted. This works for streamed and non-streamed `client.beta().messages()` calls. The Anthropic SDK for Rust introduced it in version 0.4.0 (2026-12-21) as the middleware `anthropic::beta::BetaRefusalFallbackMiddleware`.